A plugin author who keeps refining a Claude plugin, adjusting steps or criteria after using it on real work, may want colleagues to receive those changes. Hosting the plugin on GitHub serves that need, since teammates are then able to get the updates the author makes. The plugin itself is a set of files that encodes a workflow for Claude. Nothing is passed to teammates until the author picks a sharing method, and GitHub is one choice among several.